**I'm going through logged API requests from Claude Code and see `<system-reminder>` tags inside user messages that I never wrote. What are they?**

Those are system reminders, messages that Claude Code adds to the conversation to give Claude context such as your CLAUDE.md files or the list of available skills. In a logged API request they take one of two forms. A reminder can be wrapped in `<system-reminder>` tags inside a user message, which is what you found. On some models it shows up instead as its own message with the `system` role. If you write a script to pick reminders out of logs, have it check for both forms.